A chess club's tournament-report generator is a C# program whose startup code assigns both a key and a token to its Claude client. The volunteer maintaining it is about to upgrade the `Anthropic` package from v12 to 13.0.0, the first version to use Claude API version `2026-10-21`.

In v12, a client that had both an API key and an authentication token sent both, each in its own header. In v13 they share `Authorization`, so the client holds one credential: `ApiKey`, `AuthToken`, or `ClientOptions.Credentials`.

```csharp
// v12 sent both; v13 throws an ArgumentException
AnthropicClient client = new() { ApiKey = apiKey, AuthToken = token };

// One credential
AnthropicClient client = new() { AuthToken = token };
```

`null` doesn't count as a credential. To swap the one in a self-built `ClientOptions`, set the old property to `null` first.